Delegate callbacks in the Windows Zoom Video SDK depend on a message pump, a loop that processes Windows messages, and without one they never fire. Waiting with `while (true) { Sleep(100); }` after `sdk->joinSession(context)` is therefore wrong. The loop below drains messages, sleeps with `Sleep(10)` and continues until `done` is set. It comes from the partner-built Zoom plugin's video-sdk skill in Anthropic's knowledge-work-plugins repository, which titles the error "Missing Message Loop."

```cpp
while (!done) {
    MSG msg;
    while (PeekMessage(&msg, NULL, 0, 0, PM_REMOVE)) {
        TranslateMessage(&msg);
        DispatchMessage(&msg);
    }
    Sleep(10);
}
```